Olu copied a teammate's script that lists which plugin and which file each skill in their agent comes from. On his machine those columns are empty for every row, and so is the breakdown of server usage notes. He wonders whether his plugins failed to load.

The version of the TypeScript Agent SDK is the thing to check first. In `SDKControlGetContextUsageResponse`, the type that `getContextUsage()` returns, several fields require Agent SDK v0.3.304 or later: `categories[].id`, `mcpInstructions` (an array of `{ serverName, tokens }` entries), and the `pluginId` and `path` fields on `agents` and `skills.skillFrontmatter` entries. Olu should move `@anthropic-ai/claude-agent-sdk` to v0.3.304 or later. Even then, `pluginId` is absent for an entry that doesn't come from a plugin, and `path` is absent when no file defines the entry.